For subscribing a profile to marketing or unsubscribing it, one Claude marketplace plugin lists the tools `subscribe_profile_to_marketing` and `unsubscribe_profile_from_marketing`. The same plugin lists `create_profile` and `update_profile` for creating and updating, along with `get_profiles` and `get_profile` for retrieval. These six make up the profile tools of the Klaviyo plugin, whose listing also names profile insights as something users can ask for.